**Voyado Customer Engagement in the Claude marketplace: an overview**

Voyado Customer Engagement is a plugin listed in the Claude marketplace, at claude.com/marketplace/plugins/voyado-customer-engagement. Its one-line description reads "Access, analyze and build with your Voyado Customer Engagement data." That sentence names three activities, and all of them concern data that the user has in Voyado Customer Engagement.

The longer description in the marketplace listing fills these activities in. According to the listing, a user of the plugin can ask questions about their Voyado Customer Engagement data and can analyze performance. The building side covers three named kinds of output: dashboards, summaries and briefs. Read together, the capabilities run from inquiry, where a user poses a question about the data, through analysis, to producing something from the data.

Three tools come with the plugin, and the listing gives them by name:

- FindDataTool
- RunDataTool
- SuggestImprovementTool

Two of the three names, FindDataTool and RunDataTool, contain the word "Data", while the third, SuggestImprovementTool, refers to suggestions for improvement. Each name ends in "Tool" and is written as a single word with internal capitals. The listing page also carries an "Add to Claude" link, which opens in a new tab.